**Q: After a reconnect, should I compare message text to spot repeats between the history and the live Claude Managed Agents stream? Feels fragile. (PHP SDK.)**

Compare event IDs instead. Every event has an `id`, so a PHP array keyed by that ID works as a set. With `$stream` already open, fill the array from the listed history, skip any live event whose ID is present, and record each new ID as it arrives:

```php
$seenEventIds = [];
foreach ($client->beta->sessions->events->list($session->id)->pagingEachItem() as $event) {
    $seenEventIds[$event->id] = true;
}

foreach ($stream as $event) {
    if (isset($seenEventIds[$event->id])) {
        continue;
    }
    $seenEventIds[$event->id] = true;
    // process the new event
}
```

Repeats can occur because the stream buffers while the history is being listed, so an event may be in both. The `isset` check followed by `continue` drops the second copy.